Half of an insurance-quote bot's archive was produced on Claude Opus 4.8, and customers reopen those chats often. The developer wrote a script to strip the old reasoning before upgrading, fearing newer models would choke on it.

The script is unnecessary. Every Claude model reads thinking blocks (the reasoning that code sends back to the Claude API) from Opus 4.8, Claude Sonnet 5, Claude Haiku 4.5, and earlier Claude Opus, Sonnet, and Haiku models. Change the model ID and send the history as stored.

The limit appears on the way back. Models in that older group read blocks only from each other. If a chat continues on Claude Opus 5.5 and later returns to Opus 4.8, the Opus 4.8 blocks are read, while the Opus 5.5 blocks are dropped for that request with no error and no charge.